Three to five metrics, chosen at the outset and used the same way for every competitor, form the starting point of a competitive landscape deck under Anthropic's competitive-analysis skill. They should be the measures the industry really runs on. A lookup table supplies them for five industries, and for any other industry the fallback is whatever investors and operators use as benchmarks. This is Step 0 of the skill's workflow, found in the anthropics/financial-services GitHub repository.